The `networking` value of a Claude Managed Agents (beta) cloud environment can name exactly the hosts an agent needs, which lowers the risks that come with `unrestricted` access. This value selects `limited` mode:

```json
{
  "type": "limited",
  "allowed_hosts": ["api.example.com"],
  "allow_package_managers": true
}
```

Here `allowed_hosts` opens `api.example.com`. Setting `allow_package_managers` to `true` adds the package manager hosts, a set of public package registries and code hosts, for an agent that installs packages.